"Trade" labels a subset of the kept changes in a measured latency search on a Claude API workload. A change is kept when it did its job on the workload, and for each one the record notes whether it costs quality or money. If it costs either, it is a trade. The label matters for combinations, the sets of changes switched on together: kept changes that are not trades are turned on as a group, and each trade is then added to that group in turn.